**Two product analytics APIs from Anthropic**

Product analytics at Anthropic is split across two APIs, and the Claude product that an organization manages determines which one applies. Organizations on the Claude Platform use the Claude Code Analytics API. Claude Enterprise organizations use the Claude Enterprise Analytics API. Each takes its own type of key, and those keys come from different places and are issued by people in different roles.

The Claude Code Analytics API belongs to the Admin API. Its subject is developer productivity in Claude Code, reported per user and per day: how many sessions ran, lines of code, commits, pull requests, tool acceptance, and an estimated cost broken out by model. Requests authenticate with a Console Admin API key, recognizable by a prefix of `sk-ant-admin01-...`. An organization admin generates it in the Claude Console on the Admin keys page, at platform.claude.com/keys/admin-keys.

The Claude Enterprise Analytics API covers more ground. It describes engagement, adoption, and cost for the whole organization across Claude products, including chat, projects, and Claude Code. Its credential is called an Analytics API key and is created in claude.ai.

Readers browsing the Admin API reference will find both APIs listed there, which can suggest that a single key opens both. They are separate APIs, and a Console Admin API key has no access to the Claude Enterprise Analytics API. A company that runs the Claude Platform alongside Claude Enterprise can provision one key of each type and query each API for its own data.